# Decision guide: viewing, adding to, or exporting legacy memory in Claude

**First, confirm that this guide fits your account.** Claude has a new memory experience on all plans and a legacy one that remains in a small number of Team and Enterprise organizations. Seeing **Memory** in **Settings > Capabilities**, or **Generate memory from chat history** in the updated Settings layout, means legacy, and the choices below apply. Seeing **Settings > Memory**, or a **Memory from chats** setting in **Settings > Your Claude**, means the new experience.

**You want to read your memory exactly as Claude sees it.** Go to **Settings > Your Claude** and select "Manage" next to **Your memory**. If you have the older Settings layout, open **Settings > Capabilities** and click "View and manage memory."

**You would rather get it in a conversation.** Ask Claude in a chat: "Write out your memories of me verbatim, exactly as they appear in your memory."

**You need a backup, or you are taking your memory to a different AI service.** Copy the exported memory and paste it into a local file on your computer. The same file works as a backup and as the text you carry elsewhere.

**You want Claude to remember one particular thing.** Use the same settings screen that displays your memory, reached through "Manage" or "View and manage memory" depending on the layout, and add the information as an edit.

**You have memories stored with another AI provider.** Legacy users can bring them over with Claude's built-in import flow on the web or Claude Desktop. That feature is experimental, and imported memories may not always be incorporated.